Two clinics scored 96 and 99 in a satisfaction survey, and a regional manager is tempted to begin the scale at 95 so that the gap stands out. For bars, the data-visualization skill in Anthropic's Data Analyst plugin rules this out. Its accuracy principles say that bar charts start at zero, and the skill adds "Always." The reason it gives is that "A bar from 95 to 100 exaggerates a 5% difference." The manager's bars should therefore begin at zero, where the clinics appear as close as they are. Line charts are treated differently: the skill allows them a non-zero baseline when the range of variation is meaningful. A line tracking one clinic's score over time could start above zero under that condition.